# How to keep a long research session healthy on your own server

A research agent that reads documents, calls MCP tools, and saves notes to a memory store relies on several things that a self-hosted Claude Managed Agents server leaves to you. Work through these steps before the first long session.

1. **Prepare the workers for memory.** Workers, which you deploy for a `self_hosted` environment, are what sync memory stores. Give them the preparation that memory stores in self-hosted sandboxes require.

2. **Allow the OAuth token endpoint.** Refreshing an OAuth token works only when the host of the token endpoint is allowed. Skip this, and the agent runs until its token expires and then loses access.

3. **Confirm that the MCP tools arrived.** The server doesn't retry every failed MCP connection. When tools are missing, waiting might not help, and you might have to start a new session to get them back.

4. **Keep MCP results within 8 MiB.** Above that limit the result is refused, and an error is what the model reads in its place.

5. **Size documents and search results for the context window.** This failure is harsher than a refused result, because content that is too large can end the session.

6. **Write compact custom tools.** Long text in a custom tool result is cut, and nothing warns you. A tool that looks up one customer record should return that record's relevant fields, not a full export.

Steps 4 to 6 all concern size, but the outcomes differ: an error for the model, a possibly ended session, and a silent cut. Test each kind of content separately.